**I assumed the Claude for Financial Advisors drift analysis just presents clean numbers and leaves data problems out. True?**

No, it has a dedicated line for them. The portfolio-rebalance-review drift-analysis template in Anthropic's Claude for Financial Advisors plugin ends its Flags section with "Open data-quality items". That entry lists valuation, timing or reconciliation concerns that a reviewer should know about before relying on the numbers in the document. When no such concern was found, the entry reads "none identified". Separately, the Data Note near the top records how the household total reconciles, including which subtotals do not tie to it and by how much.